**Lecture notes: the accounting rules behind a Claude task budget**

Two ledgers exist whenever an agent runs under a task budget on the Claude API. The server keeps a countdown that the model reads, and the developer may keep a tally of spend. These notes cover the beta feature (header `task-budgets-2026-03-13`) on supported models such as `claude-haiku-5-5` and `claude-opus-5`.

*Terms.* A task budget is an advisory token allowance for one agentic turn. A turn, or agentic loop, is the work that follows a user message with no tool results. Compaction summarizes earlier conversation content.

**Rule 1: processed tokens count, resent tokens do not.** The countdown reflects what the model has processed in the current loop. A client that sends the whole history on every follow-up may therefore compute a different number from the one that the model tracks.

**Rule 2: compaction during a turn does not reset the budget.** When server-side compaction happens mid-turn, whatever the turn consumed beforehand continues to count.

**Rule 3: tokens from before the turn are excluded, with a present-day limit.** They do not count even if a compaction at the start of the turn summarizes them. Today this exclusion covers only the budget carried across a server-side compaction. History from earlier turns still counts while it remains in the context.

**Consequences for the developer's ledger.** To measure spend on the client, add up token usage over all the requests in the loop. Treat that sum as a record of spend, not as a copy of the countdown. The recommended practice is to choose a generous budget and let the model self-regulate against the server-side countdown.